**Worked Example: A Team Whose Next Bottleneck Is Testing**

Consider a hypothetical team following Anthropic's article "The path to an AI-native SDLC". It has cleared its first bottleneck and measures again. The article warns that a new bottleneck often appears after a fix, and it cites Anthropic's Deputy CISO, who wrote that in his experience test and CI is the most painful one for engineering teams making this change. This team finds its trouble in the Test stage: defects turn up late, so people check Claude's work several times.

The team's engineers run some checks before opening a PR, but inconsistently, which the article classes as Crawl. The next level is Walk, where people approve. The team edits its CLAUDE.md so that Claude runs the build, tests and lint before saying work is done. Claude fixes problems and shows the results, and engineers step in only if Claude gets stuck or needs a decision.

Step 3 of the article says to try a solution on one real change, with the team's own code and controls, until that change is in production and comparable to the baseline. The team books a workshop to build a feature together, one option the article names. Two days beforehand it reviews preparations and discovers that the chosen feature has no test cases. Since there would be no time to create them during the workshop, the team switches to a different use case.

Later, the team aims for Run. Before a PR opens, Claude would also use verification loops with skills like /code-review to find bugs and /verify to check that the change works in the app. Evals built on real tasks would show whether changes to Claude's setup make its work better or worse.